Employees who are used to asking Claude questions will meet something different in Claude Cowork, which works with their files, tools and browser and returns completed work (local files, desktop applications and the browser need the Claude Desktop app). Rollout messaging should prepare them by repeating one pattern every time: explain the task, supply the context and tools, say what a good result is, then return to a deliverable. This pattern is the delegation model.